A single constant named `RETENTION_YEARS` sits at the top of a freight brokerage's reporting script, and every lookup of old Claude data is checked against it. Some lookups that pass the check still find nothing.

One number can't describe the Compliance API, because six separate retention horizons govern what it can return later:

1. Activity Feed records, kept for 6 years.
2. Chat, file and project content, which follows the organization's claude.ai retention policy unless a user deletes it sooner.
3. Local session transcripts, from sessions on users' machines.
4. Remote session transcripts, from sessions in the cloud, other than Claude Tag.
5. Claude Tag session transcripts, also in the cloud.
6. Content hard-deleted through the Compliance API, which is not retained at all.

The script should classify each record by data type and apply that type's horizon in place of the shared constant.